**Q: I read `WorktreeCreate` as a notification that git just made a worktree. Is that how it works in the Agent SDK?**

No, the hook does the creating. In the TypeScript Claude Agent SDK, `WorktreeCreate` fires when Claude Code needs a worktree, and your callback creates it instead of git. After making the worktree, the callback returns its path in `hookSpecificOutput.worktreePath`, a field of the output object that the hook returns.

The companion event is `WorktreeRemove`. It fires when a worktree created by a `WorktreeCreate` hook is being removed, which makes it a place to clean up workspace resources. Its trigger is tied to worktrees that such a hook created. Both events are TypeScript-only and aren't available in the Python SDK.